**Design note: three queries for a monthly tag dashboard**

*Goal.* Show Claude Enterprise cost per cost code, including work outside claude.ai projects. The Usage and Cost Analytics API supports this through chat and session tags, which label chats as well as Claude Code and Cowork sessions. The report is in beta for eligible Claude Enterprise organizations, with the beta header `analytics-usage-cost-2026-08-24`.

*Approach.* All three panels begin from one cost request for the month and differ in grouping or filter. The tag key below is `cost_code`, and another organization would substitute its own key while leaving `claude_apps` as it stands.

| Panel | Grouping | Extra step |
| --- | --- | --- |
| Cost per value | `tags.claude_apps[cost_code]` | None |
| Project portion of each value | `tags.claude_apps[cost_code]` and `claude_project_id` | Per value, total the rows that have a project ID |
| People with usage lacking a value | `actor`, replacing the tag | Filter `claude_apps` on an empty value |

The third panel's filter is written in a URL as `tags[claude_apps][cost_code][]=`.

*Display rules.* The first panel needs a line for unassigned usage, because the API returns a row for usage with no value next to the rows for each value that has usage or cost. Amounts arrive in cents and are converted for display. A row's value is taken from its `group`, shaped like `{ "tags": { "claude_apps": { "cost_code": "CC-4410" } } }`.

*Wording.* The third panel is titled neutrally, because some cost lacks a value even for members who tag all of their work.

*Before extending.* Changing the date range or adding a dimension requires checking the limits on grouping by `tags.claude_apps` first.